**The catch-all `else` branch in an agent loop**

The final `else` branch of a Claude API agent loop breaks on any stop reason other than `end_turn` (Claude is done) and `tool_use` (Claude wants a tool run). It should never be left out. A reply cut off at `max_tokens` matches neither of the first two branches, so nothing is added to `messages`, the list holding the conversation. Without a `break`, the loop sends an identical request again, and you pay each time. In Python:

```python
if response.stop_reason == "end_turn":
    ...  # print the text and break
elif response.stop_reason == "tool_use":
    ...  # run tools and extend messages
else:
    print(f"Stopped early: {response.stop_reason}")
    break
```